**Revealing or rotating a tunnel's token from Rust**

When a program built on the Anthropic Rust SDK needs a tunnel's token revealed, it sends `POST /v1/tunnels/{tunnel_id}/reveal_token`. When it needs the token rotated, it sends `POST /v1/tunnels/{tunnel_id}/rotate_token`. The awaited result is a `BetaTunnelToken` in each case, not a `BetaTunnel`. These beta operations correspond to two methods on `client.beta().tunnels()`: `reveal_token`, which takes `TunnelRevealTokenParams`, and `rotate_token`, which takes `TunnelRotateTokenParams`.

```text
reveal:  reveal_token(TunnelRevealTokenParams)  -> BetaTunnelToken
rotate:  rotate_token(TunnelRotateTokenParams)  -> BetaTunnelToken
```